Kofi has ten minutes to explain the Model Context Protocol (MCP) to non-technical managers at his publishing house. Abstract definitions lost them last time. He wants to point at something on a screen instead.

Claude's official interface shows all three MCP server primitives in action, so he can use it as the demonstration. The workflow buttons demonstrate prompts, which are predefined workflows that the user starts. The Google Drive integration shows resources, where application code decides which documents to display and adds their content to the chat. When Claude executes code or performs calculations, it is using tools behind the scenes, and Claude decides when to call them.

Kofi can click a workflow button, add a document from Google Drive, and then ask for a calculation, naming who is in control at each step: user, app, model.